Halfway through a design review at a podcast network, the discussion stalls. Everyone agrees that the private Model Context Protocol (MCP) server holding episode transcripts needs an MCP tunnel, which gives Claude a path to a server inside a private network. Nobody is sure whether to set it up under Claude Platform or Claude Enterprise.

One question decides it: in which product will the server be used? If the network's developers are building an app or agent with the Messages API or Claude Managed Agents, the answer is Claude Platform, where MCP tunnels are in research preview and access is requested. If producers will use the transcripts while working in claude.ai, the answer is Claude Enterprise, where the feature is available and the Anthropic account team is the contact for access.

Should the answer be both, the team gets access and sets up a tunnel for each product.